An online course provider tracks Claude Enterprise spend under 26 reporting categories, yet the internal dashboard that parses the raw API response shows only 20 of them. The developer suspects the parser.

The cause is the default page size. Those categories are tag keys from project tags (beta), and a List Project Tag Keys response holds up to 20 tag keys unless more are requested. They arrive in a `data` array alongside `next_page`:

```json
{
  "data": [
    {
      "type": "project_tag_key",
      "id": "tkey_011CApj74oBi3YEPAowfXi4W",
      "key": "cost_code",
      "allow_any_value": false,
      "created_at": "2026-11-06T18:02:00Z",
      "archived_at": null
    }
  ],
  "next_page": null
}
```

Each object carries six fields: `type` (`"project_tag_key"`), `id`, `key`, `allow_any_value`, `created_at` and `archived_at`. The dashboard has to ask for more than the default to show all 26. The list covers active tag keys, newest first.